The `amount` of a `BetaMonetaryAmount`, when used for a Claude Managed Agents (beta) session budget, is a string that counts cents. In the Rust SDK, `.amount("2500")` combined with `BetaCurrency::Usd` therefore stands for $25.00, not $2,500. By the same rule, `"500"` is $5.

```rust
// 2500 cents = $25.00
let cap = BetaMonetaryAmount::builder().amount("2500").currency(BetaCurrency::Usd).build();
```